**A cleanup script nominates the wrong skill**

A construction firm's platform developer wrote a job that lists rarely used skills for retirement. Near the top is the estimating skill that site engineers launch daily by typing its name after a slash. The firm uses customer-managed encryption keys.

For organizations with those keys, the Claude Enterprise Analytics API does not count a skill that a user starts in Claude Code or Cowork with a slash command such as `/skill-name`. The omission affects skill usage, and it affects Cowork skill counts in user activity. It exists because Anthropic leaves some Claude Code and Cowork details out of analytics to protect the organization's data.

Skills that Claude invokes without a slash command are still counted, so a ranking favors them over typed ones. The counts can be zero or below actual use, and the job should not retire a skill on them.